# How to review a teardown of Anthropic organization resources in Terraform

Running `terraform destroy` against the Anthropic Terraform provider's organization resources archives some objects, deletes others, and sometimes only changes a role. Work through these steps first.

**1. Check for deletion protection.** Some resources have it, and it is on by default. While it remains on, `terraform destroy` stops with an error and none of the outcomes below happens for that resource. Each resource's arguments are on its Terraform Registry reference page.

**2. List what gets archived permanently.** Four types are archived for good:

- `anthropic_workspace`, together with its Developer API keys
- `anthropic_service_account`, together with its service account keys
- `anthropic_federation_issuer`
- `anthropic_federation_rule`

For the first two, find out what still uses those keys, since they are archived along with their parent.

**3. Note what gets deleted.** `anthropic_telemetry_destination`, an OpenTelemetry destination, is deleted rather than archived.

**4. Review memberships.** Destroying `anthropic_workspace_member` takes the user out of the workspace. Destroying `anthropic_workspace_service_account` does the same for a service account, with one exception: in the organization's default workspace, the account isn't removed, and its role is set back to `workspace_user`.

**5. Inspect federation rules before relying on a per-workspace removal.** Destroying `anthropic_federation_rule_workspace` disables the rule in that workspace. A rule whose `applies_to_all_workspaces` is `true` stays enabled there after the destroy.

Steps 4 and 5 hold the two cases where access can outlast a successful destroy: a service account in the default workspace keeps the `workspace_user` role, and an all-workspaces rule keeps working.